**`companyAnnouncements` in Claude Desktop's Code tab**

`companyAnnouncements` is a Claude Code setting that works differently in a local session of Claude Desktop's Code tab than in the terminal. With Claude Desktop v5.1231.0 or later, users see one announcement, picked at random, the first time they open the Code tab after starting the app. The announcements come from the managed source that applies on the user's computer. The key still applies in the terminal, so it can stay set.